**Q: Can a Claude Code mod intercept keystrokes?**

In the terminal, yes. Claude Code 2.1.333 (November 30, 2026) added the `ui.key` mod event. It covers a key pressed at the prompt, in a pane or above the prompt. A hook can do one of three things with that key:

- pass it on
- take it
- swap it for an editing or moving action

Two conditions apply. The event was added for the terminal, and the ability belongs to a hook that names it, so register the hook on `ui.key` by name. A mod that remaps a key to a cursor movement, for example, would use the swap option and pass on every other key.